To avoid subscribing twice to the same screen share, the Zoom plugin's raw-data example for the Zoom Video SDK looks the share action up before doing anything else:

```cpp
if (shareDataDelegates_.find(pShareAction) != shareDataDelegates_.end()) {
    return;  // Already subscribed
}
```

Entries are added only after a successful `subscribe` call on the share pipe, and a failed call ends with the newly created delegate being deleted. Each share action is paired with its own delegate. The container behind this bookkeeping is a `std::map<IZoomVideoSDKShareAction*, ShareRawDataDelegate*>` member named `shareDataDelegates_`.